**Is the `rationale` in the Zoom plugin's routing output a paragraph of prose explaining why a skill was chosen?**

No. In the `zoom-general` routing reference of the partner-built Zoom plugin (anthropics/knowledge-work-plugins), the handoff contract's `rationale` field is an array of strings in fixed forms. One string records the primary skill as `primary=<skill>`, one records the detected signals as `signals=<JSON of detected signals>`, and one lists the chained skills as `chained=<comma-separated skills>`. Signals are the boolean flags the router sets from keywords in the query. The reference's TypeScript example builds the array this way, writing `none` when nothing is chained:

```ts
const rationale = [
  `primary=${primarySkill}`,
  `signals=${JSON.stringify(signals)}`,
  `chained=${chainedSkills.join(',') || 'none'}`,
];
```